Several layers bear on web access during a Claude Managed Agents session. The organization's web settings in the Console apply there, and `allowed_hosts` does too. A developer who wants to restrict the web search and web fetch tools by domain uses `allowed_domains` or `blocked_domains`, settings that are validated and that can return validation errors.